**Is there a dedicated "disable key" method in the Claude Admin API?**

*I'm looking for a way to switch off an old Claude API key from Python, and I'd also like to relabel it so people know what it was. I expected separate deactivate and rename methods.*

One method does both jobs: `client.beta.organization.api_keys.update`, part of the Admin API in the Python SDK. Pass the key's `apikey_...` ID first, then the fields you want changed:

```python
client.beta.organization.api_keys.update("apikey_...", status="inactive", name="New Key Name")
```

Setting `status="inactive"` is what deactivates the key, while `name` gives it a new label. As the example shows, both changes can go in a single call. If you port this to the TypeScript SDK, the sub-resource is spelled `apiKeys`.